A developer at a small hotel chain is adding a chat assistant to the front desk software. She assumes that when the assistant needs live information, such as the exact time, it will go and fetch it alone, and she wonders where her own code comes in.

Tool use with Claude on Amazon Bedrock fits this job, and it divides the work between Claude and her server. A tool is a function that her server runs on Claude's behalf. The complete cycle has four steps:

1. Claude requests a tool.
2. Her server executes that tool.
3. Her server returns the results to Claude.
4. Claude incorporates that information into its final response to the user.

The two middle steps belong to her code. The guest gets an informed answer once the server has run the tool and sent its output back to Claude.